**`SimpleDirectoryReader`**

`SimpleDirectoryReader` is a LlamaIndex class, imported from `llama_index.core`, that loads documents from a local folder. The Claude Cookbook RouterQueryEngine notebook (March 1, 2024), a Python example with Claude as the LLM, points it at `data/paul_graham` and calls `load_data()`. The folder holds Paul Graham's essay "What I Worked On", and the loaded result is kept in `documents`.

```python
from llama_index.core import SimpleDirectoryReader
documents = SimpleDirectoryReader("data/paul_graham").load_data()
```